**Q: In the model-builder template from anthropics/financial-services, the auditor is listed last, so I take it the auditor writes the final file?**

No, builder is the only worker with the `Write` tool. The `model-builder` template has three leaf workers, or subagents: data-puller, builder and auditor, and neither data-puller nor auditor has `Write`. The template belongs to the financial-analysis vertical and builds DCF (discounted cash flow), LBO (leveraged buyout), 3-statement and comps models, delivered as a file. As a Claude Managed Agent it is directed by a steering event that picks a model type, a ticker and a set of assumptions:

```
Build <dcf|lbo|3-stmt> for <ticker>, assumptions: {...}
```